The Temporal plugin for Claude includes four skills. They are `temporal-cloud-setup`, which sets up Temporal Cloud and runs a sample Workflow; `temporal-developer`, which handles developing, debugging and managing applications; `temporal-ops`, which administers and diagnoses running environments from the command line; and `temporal-serverless`, which deploys and operates Temporal Workers on AWS Lambda. All four appear under "What's included" on the plugin's Claude marketplace page.